docx-js is a tool for creating Word documents using JavaScript/TypeScript, and the docx skill in Anthropic's guide "How to create Skills" tells Claude to use it when building a new Word document from scratch. The workflow has three steps:

1. Read the skill's entire `docx-js.md` file (~500 lines), never setting range limits. The skill marks this step mandatory.
2. Create a JavaScript/TypeScript file using the Document, Paragraph and TextRun components.
3. Export the result as .docx using `Packer.toBuffer()`.